Per-case detail needs a home once `/claude-api hillclimb` has stopped iterating on a Claude-powered app and the codebase is at the winning version. A user who wants to see what happened on a given eval case reads its transcript if the full viewer was built, or its trace file if the lite version was. Either way the place to look is `report.html`, which is regenerated one final time as the loop ends.